# How to Introduce a Claude-Drafted AI Policy to Nonprofit Staff

These steps apply once Claude has drafted an AI usage policy, the document that governs how a nonprofit's staff use AI tools. They follow the advice in Claude Academy's "Generate an AI policy" use case.

**Step 1: Collect what staff are allowed to do.** Pull the approved uses out of the draft. Donor communications, grant research and administrative tasks are typical examples.

**Step 2: Check the order of the draft.** Read it as a staff member would. If the default structure feels too restrictive, Claude can rearrange the sections in the same conversation. A request might read:

> "Reorder this policy so that approved use cases come before prohibited uses."

**Step 3: Open with permissions.** Start the presentation with what people can do with AI tools. Leading this way frames the policy as something that enables responsible use, instead of a document that only limits behavior.

**Step 4: Cover the restrictions next.** The limits are still presented, but they come second. In the use case's example of a youth mental health nonprofit, the prohibited uses include clinical decisions and automated beneficiary assessments, and staff would hear about those after the approved applications.

**Step 5: Connect the rules to their purpose.** The framework has three aims: protecting the nonprofit's mission, respecting its community, and letting the team use AI both responsibly and effectively. Opening with approved uses speaks to the third aim, since it shows staff where AI tools fit into their work.